**In a Claude API agent loop, what gets read from the cache and what gets written?**

*I thought that once caching was on, only the first call paid to write the full prompt.*

That holds only while requests stay close together. Suppose you set a cache breakpoint, the marker for how much of the prompt to cache, at the end of each request and use the 5-minute cache lifetime. Each request then reads the previous request's prompt from the cache and writes the rest.

Two cases write the whole prompt: the first request, and any request that starts more than 5 minutes after the one before it. Anthropic priced its Claude Opus 5.5 elapsed-time benchmark runs by this rule. The price of a cache read differs by model, so check the rate for yours.